A developer tests a mid-conversation system message, meaning a `role: "system"` entry in the Claude Messages API `messages` array, on a very short conversation with `cache_control` enabled and sees no caching. Zero appears for both `cache_read_input_tokens` and `cache_creation_input_tokens`. That result is expected, because prompt caching needs enough content before it applies. The counts remain zero until the history reaches the threshold known as the minimum cacheable prompt length.